After a pilot confirms a shoot date, a drone-photography booking bot no longer needs forecasts. Its developer wants a minimal Python SDK test of taking that tool away without touching the tool list.

Mid-conversation tool changes, in beta on the Messages API, do it with a `tool_removal` block in an appended system message:

```python
client = anthropic.Anthropic()

response = client.beta.messages.create(
    model="claude-opus-5-6",
    max_tokens=1024,
    betas=["inline-tools-2026-09-15"],
    tools=[
        {
            "name": "get_weather",
            "description": "Get the current weather for a location.",
            "input_schema": {
                "type": "object",
                "properties": {
                    "location": {"type": "string", "description": "City name"},
                },
                "required": ["location"],
            },
        },
    ],
    messages=[
        {"role": "user", "content": "Say OK."},
        {
            "role": "system",
            "content": [
                {
                    "type": "tool_removal",
                    "tool": {"type": "tool_reference", "name": "get_weather"},
                },
            ],
        },
    ],
)

for block in response.content:
    if block.type == "text":
        print(block.text)
```

The call uses `client.beta.messages.create` with the header in `betas`. Since `get_weather` is withdrawn by name, `tools` and earlier turns stay identical and the prompt cache still hits. The loop prints only the text blocks of the reply.